With `externalEditorContext` set to `true`, the buffer that Claude Code opens in your external editor on `Ctrl+G` has two parts, as in this example:

```text
# ─── Claude's last response (for reference; removed on save) ───
# I added the retry loop to fetchUser in src/api.ts and a test
# for the timeout case. Want me to wire the same retry into
# fetchOrders?
# ─── Write your reply below this line ──────────────────────────

Yes, and cap it at three attempts.
```

Claude Code strips the `#` comment lines when you save. Only the text under the "Write your reply below this line" marker is sent as the prompt, which here is the sentence about three attempts.